Consistency in following complex instructions, especially where quality and trust matter a lot, is where one Anthropic customer says the Claude models are better. The customer is Atlassian, the software company behind Jira, Confluence and the in-app assistant Rovo Chat. The claim appears in Anthropic's case study of Atlassian's AI agents and was made by the company's Head of AI, Sherif Mansour.